**How a self-hosted Managed Agents server learns about newer models**

A self-hosted Claude Managed Agents server sends model calls to the destination chosen by its `inference.provider` setting. Agents name models by their Claude API IDs, and the server translates each ID for the provider. When a model is newer than the server's release, the work needed to use it depends on which provider is configured.

Under `anthropic` (the Claude API) and `bedrock` (Amazon Bedrock), an operator usually does nothing. The server reads the provider's model list and finds the new model there.

Under `vertex` (Claude Models on Google Cloud, Google managed) and `foundry` (Microsoft Foundry), the operator adds the newer model to the `model_id_overrides` setting. Some accounts use the Claude API ID for the model unchanged. The entry is still added in that case, and it maps the ID to itself.

Under `gateway`, which sends calls to a model gateway that you run, the newer model goes into `model_map`. This is the routine step for that provider, because every model used through the gateway is added to `model_map`, whatever its age.

The three cases share one rule about applying the change. Any setting edited to support the newer model requires a restart of the servers. A `vertex` operator who edits `model_id_overrides` and a `gateway` operator who edits `model_map` both finish by restarting, while a `bedrock` operator whose server found the model in the list has changed nothing and has no edit to apply.